Since up-front thinking was off, the developer of a secondhand bookshop's cataloging agent assumed there would be nothing but text and tool calls to store. The agent runs Claude Sonnet 5.5 with `thinking: {"type": "between_tools"}` and looks up editions through tools. Yet `thinking` blocks appear in responses, and she has been rewriting them as short text before the next request.

Under `between_tools`, Claude Sonnet 5.5 still writes notes between tool calls. A note longer than a sentence or two comes back as a `thinking` block, and the block carries a summary of the note.

These blocks should go back unchanged, together with the rest of the assistant turn. Although she sees only a summary, a block that is sent back gives the model the full note it wrote. Her agent should therefore store each assistant turn as received and include it whole in the next request.